**I'm new to this and none of our customers is approved yet. What will the Enterprise Frontier Safeguards data look like once one is?**

When you retrieve an approved user profile on Claude Platform with `GET /v1/user_profiles/{id}`, its `programs.efs` field has this shape:

```json
{
  "status": "active",
  "features": {
    "data_retention_exemption": { "status": "active" },
    "cmek": { "status": "active" },
    "storage": { "status": "active" },
    "human_review_exemption": { "status": "active" }
  }
}
```

The outer `status` is the customer's overall Enterprise Frontier Safeguards (EFS) status. Inside `features` are four keys, and each maps to an object with its own `status` instead of a boolean, so your parser should read, for example, `features.cmek.status`.